**What do I have to fill in when I open a pull request against Claude Quickstarts?**

The anthropics/claude-quickstarts repository on GitHub, a collection of starter projects for building applications on the Claude API, keeps its pull request template at `.github/pull_request_template.md`. That template has six sections, in this order: Description, Quickstart, Type of Change, Testing, Screenshots and Additional Notes.

Description asks you to describe the changes you've made. Quickstart, Type of Change and Testing each come with checkboxes. Screenshots is conditional: its prompt reads "If applicable, add screenshots to help explain your changes". Additional Notes, the last one, is the place for any further context or notes about the changes.